**Writing a thin HTTP wrapper. Which headers does the Claude API's get-file-metadata call take?**

Three headers are listed for Get File Metadata (`GET /v1/files/{file_id}`, in the beta files part of the Claude API reference), and each is optional. `anthropic-version` is a string; the reference examples set it to `2026-10-21`. `anthropic-beta` is an array of `AnthropicBeta` values. `anthropic-workspace-id` is a string, and it appears in the example request for Claude Platform on AWS.

Credentials are sent in addition to these three. A request to api.anthropic.com, for instance, carries the API key as a Bearer token:

```bash
curl https://api.anthropic.com/v1/files/$FILE_ID \
    -H 'anthropic-version: 2026-10-21' \
    -H "Authorization: Bearer $ANTHROPIC_API_KEY"
```